Kwame maintains an integration that lets Claude read and update bookings for a chain of yoga studios. He is about to send it in for public listing and would like to catch problems before a reviewer does. What should he check?

For Model Context Protocol (MCP) servers headed to the Anthropic Directory, the `build-mcp-server` skill in Anthropic's `mcp-server-dev` plugin says to run a pre-submission checklist. The skill names four things that it covers:

- the read/write tool split
- required annotations
- name limits
- prompt-injection rules

The skill gives only these headings and links to https://claude.com/docs/connectors/building/review-criteria, so Kwame goes there for the criteria themselves. In the skill's order, the checklist comes after testing the server against real Claude and before the submission.